Someone who wants to analyze advertising and marketing data while working in Claude, Cowork or Claude Code can do so through Windsor.ai, which supplies data from sources such as Instagram, TikTok, Google Ads and Search Console. The plugin that provides this connection appears in the Claude marketplace on claude.com under the name Windsor.ai Ads and Marketing Data.